Hana runs product for a company that makes scheduling software for gyms. She wants AI features inside the app itself, and her two developers have never built with a language model.

Anthropic's coding solutions page speaks to this, saying developers can integrate Claude's capabilities into their apps and "deliver production-grade solutions faster." It points to three resources. Anthropic's API lets a team customize how Claude fits into its solution. The Workbench is where the team improves and evaluates its prompts, the instructions sent to Claude. Rich docs and tooling, Anthropic says, can "turn anyone into an AI developer."

For Hana's team, that gives a division of labor: the API connects Claude to the app, the Workbench is for refining and checking prompts, and the documentation is for the developers who are new to the field.